Mei cloned her team's error-fixing bot onto a new laptop. On startup it reports that a lockfile is missing, although a colleague set everything up weeks ago on another machine.

The bot is the Sentry autofix quickstart in anthropics/claude-quickstarts. When startup says `claude-lock.json` is missing or has no agent, either `./agents/setup.sh` has not run in that directory or the lockfile was deleted. The fix is to run the script:

```bash
./agents/setup.sh
```

One warning applies to Mei's case. If the Managed Agents resources still exist, `ant apply` would create new ones. The old resources should then be archived in the Console.